Managed Agents, a Claude Platform product, keeps interleaved thinking always on. Interleaved thinking means that Claude can reason after a tool returns and before it acts again. The feature is one part of adaptive thinking, and Managed Agents sets adaptive thinking itself. The status differs from the Messages API, where interleaved thinking is on by default, not always on.